**Maintenance window log: reloading PgBouncer into session mode on Kubernetes**

This sample log covers self-hosted Claude Managed Agents on Kubernetes, prepared for release 0.20.0. The servers use the PgBouncer connection pooler in transaction mode, and the operator runs PgBouncer and plans to reload it.

**01:50, goal restated.** We must be out of transaction mode before upgrading. In that mode, 0.20.0 can end agents' sessions permanently unless PgBouncer is 1.26 or later, and our current release can stall behind 1.26 or later. The hour is quiet on purpose, because requests can fail while we switch. The database and the pool already allow 58 connections for each server.

**02:00, mode set.** Edited `pgbouncer.ini`:

```ini
pool_mode = session
```

Changed the override for our database as well. A user override would need the same edit.

**02:03, PgBouncer reloaded.** A reload isn't a restart. When the mode changes this way, some API requests fail, and sessions can go unanswered for several minutes unless the servers restart. Ran this right away:

```bash
kubectl -n cma-server rollout restart deployment -l anthropic.com/role=server
```

The alternative for a PgBouncer that you run yourself is to stop it with its `SHUTDOWN` command and start it again. With a PgBouncer that a provider manages, restart the servers right after the change, as we did here.

**02:10, waiting.** No test until the restart finishes.

**02:14, verified.** Started a session to check that the servers work, and it ran.

**Follow-up.** We stay in session mode for now. Returning to transaction mode requires PgBouncer 1.26 or later and certainty that we're keeping 0.20.0.